**Q: Quick sanity check before I write a porting plan: which Claude features can I stop worrying about when switching platforms?**

These are generally available (GA) on all five platforms, meaning the first-party Claude API, Claude Platform on AWS, Amazon Bedrock, Google Cloud Vertex AI and Microsoft Foundry:

- Messages, streaming and tool use
- PDF input, citations and search results content blocks
- Adaptive thinking and effort, plus extended thinking
- 1M context windows
- The client-implemented bash, text editor and memory tools
- Token counting

Bedrock needs a second look for some models. Token counting is unconfirmed there for Claude Fable 5.2 and Claude Mythos 5.2. Bedrock serves those two on its `bedrock-runtime` endpoint only, so check that endpoint's documentation page for what it lacks.